Among the documents an estimator drops in during setup is an old quote. It uses an unusual word for a work area, mentions a process the shop ran once, and shows a labor rate. Should any of that become plant configuration? The `onboarding` skill of the Claude for Manufacturing plugin says not from that file alone. Claude is told to take no vocabulary or capability from a single document: it needs two consistent sources, or it asks. The rate is handled under Step 10, which captures commercial rates. A rate found in a file appears once, only in the internal rates section of the approval draft, with the file name given as its source. It is written only when the user says yes.